**Q: Doesn't `claude --continue` always reopen whatever ran last? My script ran `claude -p` a minute ago, but `--continue` opened an older chat.**

It doesn't cover every kind of session. Claude Code leaves three kinds out of both the session picker and `claude --continue`: sessions created with non-interactive `claude -p`, sessions created with the Agent SDK, and sessions whose first prompt was a `/loop` command.

You can still resume a `-p` or Agent SDK session by passing its ID:

```
claude --resume <session-id>
```

Adding `-p` also changes what `--continue` considers. This form includes `-p`, SDK, and `/loop` sessions:

```
claude -p --continue
```